A delivered email sequence can be refined or extended in five offered ways. The user may want a companion sequence, such as a post-purchase follow-up once a lead nurture converts, or A/B test variants drafted for the subject lines. Other choices are a version for a different audience segment, an added branching path for a particular scenario, or revised copy or tone in one email. Claude is instructed to propose these by the email-sequence skill of Anthropic's Marketing plugin.